**`/resume` on an SSH host: what listing sessions fetches**

`/resume` in Claude Desktop 6.28899.6 or later lists Claude Code sessions saved on a Linux or macOS SSH host when the deployment uses Amazon Bedrock. To build the list, Claude Desktop fetches the first 64 KiB and the last 64 KiB of every session file that passes its Amazon Bedrock check, which excludes sessions holding another provider's reply or ever opened under a Claude sign-in. For the folder's other session files, the device receives only the name, the project folder's name, the size, and the time.